After his company put a new gateway in front of its model traffic, a web developer finds that Claude Code keeps refusing actions, both in his terminal and in a scripted `claude -p` job.

The feature affected is server-side classifier review, through which Claude Code's auto mode asks the server to check actions. An LLM gateway or proxy can block that review. The real fix belongs to whoever runs the gateway: they need to pass the review request and the results through.

Until the gateway is fixed, if auto mode denies actions, he should switch to Manual mode, in which Claude Code asks him before most edits and commands. His scripted job needs an extra step. Sessions such as `-p` runs can't prompt anyone, so he also adds allow rules, the permission rules that pre-approve tools, for the actions he wants Claude to take.